If you raise the spending cap on a scheduled deployment in Claude Managed Agents (beta) and a session in progress still shows the old limit, that is expected behavior. Each session takes its cap at the moment it starts and keeps it, and the session is where that cap can be modified. An update to the deployment's `budget` is forward-looking: runs started afterward pick up the new value, while running sessions do not.